A price comparison tool launches a crawl of 50 shops. Claude's reply to the "crawl started" message comes back empty and is dropped. Seconds later the first five shops report prices, with the crawl far from done. The developer is tempted to paste those prices into the existing block.

The crawl is an async tool call on the Claude API, and that block is its first running result, the one that initially told Claude the work was `running`. It sits in the last `user` message, which can contain just one result for the call. Output doesn't belong in a first running result, so the block stays as it is and the prices are held back.

Two paths remain. Keep waiting and deliver the prices in the call's final result. Or, for speed, send the request again, get Claude's response, and then send the prices as a late result.